**Skill names that never reached the analytics API**

Some skills written outside Anthropic, an organization's own among them, went unnamed in chats that the November 20, 2026 session change had reached. Two endpoints of the Claude Enterprise Analytics API showed the effect. List User Activity could leave those skills out of `distinct_skills_used_count`, lowering its total across the `chat` and `sessions` objects of `chat_cowork_unified_metrics`. Get Skill Usage could leave those chats out of the skills' spend, giving a lower `estimated_overage_spend` and a lower or `null` `attributed_list_price`.